`session.status_idled` is the Claude Managed Agents (beta) webhook event for an agent that is awaiting input, such as a tool permission approval or a new user message. A typical Python handler matches it on `event.data.type`, retrieves the session by `event.data.id`, and works with the fetched session. Returning 204 acknowledges the event, as any `2xx` status would. Here `client` is an `anthropic.Anthropic()` instance, `event` is the verified event, and `notify_user` is your own function.

```python
if event.data.type == "session.status_idled":
    session = client.beta.sessions.retrieve(event.data.id)
    notify_user(session)
return "", 204
```